When a florist-supply wholesaler's agent mis-ordered vases on a vendor site, nobody could reconstruct what it had clicked. The developer now wants established practices for the code that executes Claude's browser actions, and searches for advice written only for browsers.

The guidance for the computer use tool covers this case, because it applies to executors for the browser use tool (`browser_toolset_20260801`) as well. An executor is your code that runs each call Claude makes. Three topics transfer:

- implementation best practices, namely action delays, action validation and logging
- optimizing model performance with prompting
- managing screenshot history

Logging addresses the missing trail, and action validation adds a check on actions like that order. Borrowing this advice doesn't mean switching tools. The computer use tool itself is the right choice when a task leaves the browser and Claude needs control of a full desktop.